Batches and `count_tokens` in the Claude API both return a 400 when a request forces tool use on a model that does not support it. The forcing values of `tool_choice` are `{"type": "any"}`, which requires at least one tool, and `{"type": "tool", "name": ...}`, which requires the named tool. The models concerned are Claude Fable 5.1 and 5.2, Claude Mythos 5.1 and 5.2, Claude Opus 5.5 and 5.6, and Claude Sonnet 5.5 and 5.6. `{"type": "auto"}` and `{"type": "none"}` remain valid for these models.